**What if? Five situations in the Verification Portal**

A company getting Enterprise Frontier Safeguards (EFS), in beta on Claude Platform, may pass through the Verification Portal at portal.anthropic.com.

*What if the portal asks questions before offering the terms?* It can ask about use type and protected health information (PHI), for your organization and for others linked to it. Treat the use answer as live, since it can take effect immediately. **Customer use** ends access meant only for internal use, can block some requests, and needs Anthropic support to reverse.

*What if staff tools and a customer product share one organization?* Answer **Customer use**, then move the staff traffic to a separate **Internal use** organization. The portal can create one or link one you have, and the link between the two is permanent.

*What if an Internal use organization must become Customer use?* Support handles some of these switches, for example when the company accepted the EFS terms, has Cyber Verification Program access, or has any form of zero data retention.

*What if a linked organization has no PHI and no EFS access?* Click **Change** at the end of the portal's **Enterprise Frontier Safeguards** page and answer the PHI question. Only support can remove the no-PHI record. With a Business Associate Agreement and Legacy Zero Data Retention, never answer **No** for your current organization, because it might already hold PHI.

*What if the card shows another button?* **Apply** means you need to apply, and **View** means an application awaits a decision. **Configure** on the Claude Console Programs page means access exists. For failed sign-ins or unexplained cases, ask your account team or support.